Being treated as inactive, and becoming subject to retirement, was the outcome for any pre-existing Model Context Protocol (MCP) Working Group or Interest Group that let 8 weeks pass without producing a charter. Grandfathered status did not exempt a group from this. The 8 weeks counted from the acceptance of SEP-2149, the Final Process SEP created on 2025-01-15 that set this rule alongside MCP's group governance rules and charter template.